An operations lead at a legal research startup needs one of the firm's users to enroll in a program. That user is represented by a user profile on the Claude API. The lead asks an engineer what exactly to send so that the user gets a sign-up link.

The engineer uses the Claude API's Create Action URL endpoint, `POST /v1/user_profiles/{user_profile_id}/action_urls`, which returns a link to the Verification Portal. The documented action type is `UserProfileEnrollEndUserAction`, meaning that the end-user whom the profile represents enrolls in a program. On the wire, this action is identified by the `type` value `enroll_end_user`, and the whole request body is:

```json
{"action": {"type": "enroll_end_user"}}
```

The lead then gives the `url` from the response to that user.